# What a DELETE on a Claude Tag Bundle's target path does

Sending a DELETE request to `/v1/organizations/claude_tag/bundles/{bundle_id}/targets/{target_id}` in the Claude API takes a Bundle off a Slack channel or Slack workspace. The path runs from the organization to `claude_tag`, then to `bundles` and one Bundle's ID, then to `targets` and one Bundle Target's ID. This combination of method and path is the beta Claude Tag endpoint named Detach Bundle.